Someone who wants to mask patient identifiers and other personally identifiable information (PII) in a piece of text, and get the real values back afterwards, is describing pseudonymisation with restoration. A plugin on the Claude marketplace offers both steps and, according to its listing, performs them on-device. That plugin is called Redacta, and its page is claude.com/marketplace/plugins/redacta.